**If coding agents let a team ship far more changes, what did Delivery Hero expect to become the next bottleneck?**

Rodrigue Schäfer, Vice President of Platform at Delivery Hero, held that the constraint shifts downstream as agentic engineering speeds up the development phase. In the Claude customer story on Delivery Hero he put it this way: "If you churn out five times more changes to your production environment, you will have five times more incidents if the change failure rate remains at the same level." The condition matters to his point. Incidents scale with the volume of changes when the share of changes that fail stays constant. His remark came as Herogen, Delivery Hero's autonomous software delivery agent, was producing more than 100 merged pull requests per day.